**I figured our Claude organization's audit log would show every job Claude Tag ran in Slack. Is that right?**

Not quite. For Claude Tag (Claude working in your team's Slack channels), the organization's audit log is a record of admin changes, not of tasks. You read it through the Compliance API, and it captures workspace disconnects, scope removals, and the changes that channel managers make.

So it is the right log for questions about configuration, such as what a channel manager altered or whether the workspace was disconnected. For the jobs themselves, look elsewhere: the Slack thread, the work Claude Tag produced, and the audit log of whichever connected tool it acted in.